Devraj maintains the build servers at a game studio. He has been asked what his team must operate to run Claude Code cloud sessions on its own hardware, and whether the spare Windows machines will do.

A Claude Code self-hosted environment, in public beta on Team and Enterprise plans, involves two processes that the operator runs. The runner executes the cloud sessions on the team's hosts. The autoscaling orchestrator is optional: it starts runners as sessions queue. Both processes run on Linux or macOS, and defaults such as `/workspace` and `~/.claude` assume those systems. Windows isn't a supported runner host, so Devraj should pick Linux or macOS machines.

For the authoritative list of flags in the version he installed, he runs:

```bash
claude self-hosted-runner --help
```